The finance team at a logistics firm had a habit of changing the effort setting by hand at the start of every Claude conversation, because their modeling work needed a different level than the rest of the company used. Their administrator, Dele, wanted that step gone.

On Claude Enterprise plans, a custom role can carry its own default effort level. It applies to new conversations on that role's default model, so finance members start at the chosen level without adjusting anything. Dele sets it in the role editor's Models tab, under Default model. There is one ceiling: the role's default effort level can't be higher than the organization's effort cap for the default model, which is the highest level the organization lets members select for it. The role only affects members whose role is set to "Custom."